**Troubleshooting workspace folder problems in Claude Desktop on 3P**

Each symptom below traces to `allowedWorkspaceFolders`, the managed-configuration list of folders inside which users of Claude Desktop on third-party (3P) may attach workspace folders.

**Code sessions don't start, and no folder can be attached.** Check whether the value is `[]`. An empty list produces both effects. The agent can still create files in its sandbox scratch space and use skills, live artifacts, memory notes, and similar files that Claude Desktop keeps for the user. The remainder of the filesystem is reachable only through programs running as the user, such as local MCP servers, plugin hooks, and mods.

**A listed folder isn't available on some devices.** Look for a `%VAR%` in the path. Only a fixed set of tokens is recognized, including `%OneDrive%` and `%USERNAME%`. An entry adds no folder if it uses a token outside that set or if the variable is unset on that device. For per-user roots, a leading `~` expands to the home directory.

**Files added to a project aren't in `~/Claude/Projects`.** In Claude Desktop 20.24353.0 or later, when the list omits that path, the app stores them in `Claude/Projects` inside a listed folder located in the user's home folder. Listing either `~/Documents` or `~/Documents/Claude` leads to `~/Documents/Claude/Projects`. Anyone with whom the user shares that listed folder can read the project's files.

**Users can't add files to a project.** In those same versions and under the same condition, the app passes over some folders, such as code repositories and Dropbox folders. If the list holds no folder that it can use, adding files isn't possible.